**We have a custom role in Claude Enterprise with unified Claude switched off. My understanding is that the default-on rollout didn't override that. Can you confirm?**

Your understanding is correct. Unified Claude is the experience that brings chat and Claude Cowork together. When Anthropic made it on by default for eligible existing Claude Enterprise organizations, custom roles with unified Claude turned off did not get it. The Claude changelog words this as those roles "don't get it today," so the statement describes the situation at the time of that announcement. Such roles were listed as an exception alongside organizations with HIPAA, customer-managed encryption keys, or zero data retention for Claude Code, which kept their current experience.